**Several Claude Code sessions cooperating on one job**

Suppose you want several Claude Code instances to work on one problem, each with a separate context window, messaging one another directly, while a single session hands out tasks and pulls the results together. You also want to speak to any one of those workers yourself without routing the message through the coordinating session. Claude Code calls this arrangement an agent team: the coordinating session is the team lead and the workers are teammates. The feature is experimental and stays off until you enable it.